**I'm new here, and Claude just told me I've reached my limit. Our group shares a monthly budget. Do I have to track someone down to get more, or is there a simpler way?**

You can ask for more from inside Claude, and the request goes to your admins. This holds for anyone who hits a limit under pooled budgets, the Claude Enterprise feature that gives a group one shared monthly amount. Members are stopped either because their own limit ran out or because every pooled budget they can use is spent, and the same in-product request is available to anyone who reaches a limit.